Reading from a session and writing to it both begin by identifying the session. A Python client for Claude Managed Agents (beta) puts the `sesn_` ID in first position, without a keyword, in either direction:

```python
# Reading needs only the ID
client.beta.sessions.events.stream(session_id)

# Writing needs the ID plus a list of event objects
client.beta.sessions.events.send(session_id, events=[...])
```

The list on the write side holds objects such as a `user.message` or a `user.custom_tool_result`. Writing is the job of `client.beta.sessions.events.send`, and reading is done through `client.beta.sessions.events.stream`, normally inside a `with` block.